A checkout page on a bakery's website misbehaves, and Marcus, the front-end developer, has an assistant check the browser's error messages. The result comes back empty, yet he is sure the page logged something when it first loaded.

Both things can be true. The `read_console` action of the browser toolset in the beta Messages API on the Claude platform returns console output, meaning log entries, errors and warnings, one line per entry. It covers only what accumulated since the driver attached to the tab and since the last read. For a tab that predates the attach, an empty result does not mean there was no traffic.

If the bakery's tab was already open before the driver attached, its early messages fall outside that window, and entries returned by an earlier read do too. The input takes an optional `tab_id`, shown with an example value:

```json
{"tab_id": "checkout-tab"}
```